**Q: Can a customer type $49.99 as our app's monthly cap during approval? And must they set a cap at all?**

Cents aren't an option: the **Set a monthly spend limit** screen on the Linked billing approval page (beta, Claude Platform OAuth) takes your app's spend cap in whole US dollars, such as 50. The spend cap limits what your app can bill that customer's Claude organization each month. Nothing is prefilled, since the amount field starts empty. Entering a number is optional: the person can click **Continue without a limit** and confirm. That choice saves no new cap, so an earlier cap for your app, or otherwise their default cap, still applies. Until your app is live, different rules for caps while testing apply.